**Q: Back from lunch, and my Claude Admin API requests get 401 from the same shell. Do I have to go through the whole `ant auth login` again?**

Try something smaller first. The `org:admin` token stored in `ANTHROPIC_AUTH_TOKEN` is short-lived, and nothing refreshes it in that variable. Once requests begin returning 401, the first step is to repeat the `export` command you ran after signing in with the `ant` CLI:

```bash
export ANTHROPIC_AUTH_TOKEN=$(ant auth print-credentials \
  --profile admin --access-token)
```

If the old token has expired, this command gets a new one and puts it in the variable. Retry your request afterward. A fresh login is the second step, needed only when the 401 responses continue after the re-export.